TELUS, the Canadian communications technology company, was the subject of an Anthropic customer story that gave three measures of AI adoption. The story counted 57,000 team members actively using generative AI in their work. It also reported more than 13,000 custom AI solutions created by team members across all departments, and it said that engineering teams were shipping code 30% faster.